A user who types "go ahead" or "don't run that" hasn't approved or refused anything at the API level. In Claude Managed Agents with async tools (beta), such text leaves a pending tool call neither allowed nor denied. Calls stay open and scripts keep going as well, apart from what happens after certain stops. This is how the `user.message` event behaves, so a client shouldn't rely on it as a confirmation or as a way to close a call.